Suppose one Claude Code plugin marketplace lives on GitHub and another on a company's own git server. The first needs the type `github` and a `repo`; the second needs the type `git` and a `url`. Each type string goes in an inner `source` field nested within an outer `source` object, and both entries go in `settings.json` under `extraKnownMarketplaces`:

```json
{
  "extraKnownMarketplaces": {
    "acme-tools": {
      "source": {
        "source": "github",
        "repo": "acme-corp/claude-plugins"
      }
    },
    "security-plugins": {
      "source": {
        "source": "git",
        "url": "https://git.example.com/security/plugins.git"
      }
    }
  }
}
```